# Code review: loading and querying the Contextual BM25 index

**Under review:** the loading and search methods of `ElasticsearchBM25`, the Python class that gives the Claude Cookbook guide "Enhancing RAG with contextual retrieval" (September 13, 2024) its BM25 keyword search over chunks and their generated context.

```python
def index_documents(self, documents: list[dict[str, Any]]):
    actions = [
        {
            "_index": self.index_name,
            "_source": {
                "content": doc["original_content"],
                "contextualized_content": doc["contextualized_content"],
                "doc_id": doc["doc_id"],
                "chunk_id": doc["chunk_id"],
                "original_index": doc["original_index"],
            },
        }
        for doc in documents
    ]
    success, _ = bulk(self.es_client, actions)
    self.es_client.indices.refresh(index=self.index_name)
    return success
```

**Field rename.** The input key is `original_content`, yet the indexed field is `content`. Anyone adapting the loader should keep that translation, since the query refers to `content`. The other four keys pass through unchanged.

**Loading.** There is one action per chunk, all submitted through the `bulk` helper, and a refresh follows the load.

The search method opens as follows:

```python
def search(self, query: str, k: int = 20) -> list[dict[str, Any]]:
    self.es_client.indices.refresh(index=self.index_name)
    response = self.es_client.search(
        index=self.index_name,
        query={
            "multi_match": {
                "query": query,
                "fields": ["content", "contextualized_content"],
            }
        },
        size=k,
    )
```

**Call style.** `index`, `query` and `size` go straight to the Elasticsearch Python client; nothing is wrapped in `body=`. Index creation is consistent with this. It checks `indices.exists(index=...)` and, when the result is false, calls `indices.create(index=..., settings=..., mappings=...)`. A patch that introduces `body=` departs from the class's pattern.

**Query fields.** Both fields in `multi_match` are needed for the search to be contextual. Listing only `content` would leave the generated context out of keyword matching.

**Output.** The method turns each entry of `response["hits"]["hits"]` into a dict of `doc_id`, `original_index`, `content`, `contextualized_content` and `score`, and the default request is for 20 hits.